`ant` is the command name of the Anthropic CLI, and its coverage of the Claude API is complete at the resource level: each resource the API offers appears as a shell subcommand. Agents, environments, skills, vaults, files, sessions and events are all Claude API resources, so each can be reached from a terminal or a CI job. The CLI talks to the same API as the Anthropic SDKs.